**Subagent calls and Claude Fable 5 fallback**

Subagent calls need the fallback configuration just as a main agent's calls do. In an application that runs multiple agents on Claude Fable 5 in one session, every agent's API calls must include the setting that retries a classifier-blocked request on the fallback model, Opus 4.8. Fallback behaves per agent: when a refusal occurs, only the agent that received it moves to the fallback model, and the other agents stay on Fable 5.